**Building a transcript exporter for desktop Claude sessions. Paths, scope, throttling?**

The Compliance API (Claude Enterprise only) calls sessions on users' machines local sessions and serves them through three read-only endpoints:

```text
GET /v1/compliance/apps/sessions/local
GET /v1/compliance/apps/sessions/local/{session_id}
GET /v1/compliance/apps/sessions/local/{session_id}/messages
```

The first lists session metadata, the second retrieves one session's metadata, and the third returns one session's transcript. Each needs a Compliance Access Key with the `read:compliance_user_data` scope. An Admin API key (`sk-ant-admin01-...`) gets 403 Forbidden.

For throttling, these calls count only against the shared Compliance API rate limit. The second request budget, which applies to the remote (cloud) session endpoints, does not apply to them.